A recruiting agency wants its interview page to offer three buttons: soften what is behind the speaker, show the company's office photo there, or go back to the plain camera view.

In the Zoom Video SDK for Web these are virtual backgrounds, and one method handles all three: `stream.updateVirtualBackgroundImage()`. Passing `'blur'` blurs, an image URL sets a custom background, and `undefined` removes it. Some devices do not support the feature, so the Zoom plugin says always to check `stream.isSupportVirtualBackground()` first.

```javascript
const stream = client.getMediaStream();

if (stream.isSupportVirtualBackground()) {
  // Blur background
  await stream.updateVirtualBackgroundImage('blur');

  // Custom image background
  await stream.updateVirtualBackgroundImage('https://example.com/bg.jpg');

  // Remove virtual background
  await stream.updateVirtualBackgroundImage(undefined);
} else {
  console.log('Virtual backgrounds not supported on this device');
}
```

Each of the agency's buttons would run one of those three calls.